**Motivation, Specification and Rationale in an MCP SEP**

Motivation, Specification and Rationale are three sections of a Model Context Protocol (MCP) Specification Enhancement Proposal (SEP), and each has its own standard. Insufficient Motivation is by itself grounds for rejection. The Specification must be detailed enough for independent, interoperable implementations. The Rationale records the alternatives considered, the objections raised and the evidence of consensus.